`found` is one value of the `type` field in `purview_sensitivity_labels`, the object where Anthropic's Compliance API reports an uploaded file's Microsoft Purview sensitivity labels. It means that the `labels` array lists the labels Anthropic found, up to 16 of them. The value does not guarantee a full list: `labels` can be empty, and it can be incomplete. Sensitivity labels in the Compliance API are in beta for Claude Enterprise organizations.